Platform administrator Ruth set a team's cloud environment to have no network access. A developer there gave Claude the link to a colleague's design page, got an approval prompt before Claude would read it, and asked Ruth whether she had misconfigured something.

The prompt is expected. The design page is a Claude Code artifact, a live web page on claude.ai (Pro, Max, Ultra, Team, and Enterprise plans), and Claude can read such pages with the Artifact tool. In a cloud session without network access, which for a cloud environment is the **None** level, Claude Code can ask for approval before that read, in addition to any prompt the permission mode or rules call for.

Who approves varies. In auto mode, a permission mode with a classifier that reviews actions, the classifier can approve instead. In a Cowork session, only the user can approve.